The **Connect workload** wizard in the Claude Console, used with its **Microsoft Entra** tile, registers a federation issuer whose `max_jwt_lifetime_seconds` is `7500`. No field in the wizard lets you change that number while the issuer is being created. Azure managed identity workloads need `86400`, because their tokens can last 24 hours. After completing the wizard, open the **Issuers** tab of the Workload identity page and edit the issuer, or make the same update through the Admin API. With the higher value, a leaked Microsoft Entra token can be exchanged for longer.